**Support answer: "My cooking assistant stopped numbering its steps on Claude Fable 5.1"**

> We run a recipe chatbot on the Claude API. Ten-step recipes now arrive as long, dense paragraphs. Our system prompt says "Never use lists, headers, or bold." What changed?

That line suits earlier models, which overused bullets and bold in chat. Claude Fable 5.1 leans the other way: bold appears less, and headers, lists, and quotation marks are less likely. Delete the ban, or substitute a rule that says when formatting fits, such as Anthropic's sample:

```text
Use lists and bullet points when asked to, or when the content is multifaceted enough that they help with clarity. If the person explicitly requests minimal formatting, always format your responses without bullet points, headers, lists, or bold emphasis, as requested. In conversational, personal, or emotional exchanges, keep to plain prose.
```

Density is a separate matter. In some cases Claude Fable 5.1 writes longer sentences and breaks paragraphs less often than Claude Fable 5. A brief instruction tends to work: "Please remove all mannered prose." Mannered prose means metaphor and flourish in place of direct statement. Put the sentence in a user message if you can, and in the system prompt otherwise.

Mind the rollout. New conversations can start with the revised system prompt. For conversations already in progress, leave `system` as it is and deliver the new rule as a mid-conversation system message, because changing the system prompt mid-session makes replayed thinking blocks fail the API's prefix check. The same append-only approach covers tool changes, per-turn reminders (turn-scoped system messages, in beta behind the header `mid-conversation-system-clear-at-2026-08-21`), and trimming (server-side compaction or context editing).